**The written definition of a good result**

A written definition of a good result is the first thing to produce for a feature on Claude Platform, ahead of choosing among a single request, a workflow of several requests, and an agent that picks its own steps. It gives the developer something to test the simplest option against. For replies to support tickets, the definition might say that a good reply answers the customer's question, follows the refund policy, and needs only light edits before it goes out.